**`client_credentials` clients and MCP step-up authorization**

A `client_credentials` client is a Model Context Protocol (MCP) client that acts on its own behalf instead of for a user. After a scope-related error, the 2026-07-28 MCP authorization specification gives it two choices: it MAY attempt step-up authorization, which means requesting a new access token with more scopes, or it MAY abort the request immediately. The rule for clients that act for a user is stronger, since those clients SHOULD attempt the step-up flow.